**One equality test decides whether to resume**

A client that wants to continue a paused Claude turn needs a token, and only one value signals that it can resume. Excluding the known alternatives, `unavailable` and the refusal-time `available_on_other_model`, is fragile, since more types may be introduced. This Python works on the parsed JSON of a response from the Resumable Messages beta:

```python
resumption = response["stop_details"].get("resumption") or {}
token = None
if resumption.get("type") == "available":
    token = resumption["token"]
```

The tested field is `stop_details.resumption.type`, and the exact value to match is `available`.